**Turn off auto-review** is an option in a notice that Claude Science shows above the message box when a chat uses usage credits instead of the plan's included usage. Auto-review, the automatic check Claude runs after an analysis with code, keeps running on those credits. Selecting the option turns auto-review off for all of the user's chats, and it also stops an automatic review that is running in the chat currently open.